Managing which workspaces appear on a telemetry destination's workspace list takes three Claude API operations: reading the list, adding one workspace, and removing one workspace. They are named List Telemetry Destination Workspaces (`GET`), Add a Telemetry Destination Workspace (`POST`) and Remove a Telemetry Destination Workspace (`DELETE`). All three belong to the organization endpoints and share this base path:

```
/v1/organizations/telemetry_destinations/{destination_id}/workspaces
```

Listing uses the base path as written. Adding and removing append `/{workspace_id}` to name the workspace involved.